Production traffic should shift to the Google-operated Claude service only after you have reviewed its rate limits. The work leading there starts with confirming access for your project and for the identity that makes calls. Installing the SDK package with the Vertex client (`AnthropicVertex` in Python) comes next, followed by changing the code that imports and creates the client. After that, verify model IDs and feature support, and finish with a test request. Those five steps are the migration from Claude Models on Google Cloud (Anthropic managed) to Claude Models on Google Cloud (Google managed).